Starting from a local `data.csv` plus an agent and an environment that already exist, a Python program needs two calls to put an agent to work on that file in Claude Managed Agents (beta):

```python
file = client.files.upload(file=Path("data.csv"))
session = client.beta.sessions.create(
    agent=agent.id,
    environment_id=environment.id,
    resources=[{"type": "file", "file_id": file.id, "mount_path": "/data.csv"}],
)
```

Order matters, because the session's resource entry needs the ID that the upload produces. The upload is a Files API call, `client.files.upload()`, and the mount happens in `client.beta.sessions.create()`. Sessions on Amazon Bedrock obtain files another way, without the Files API.